**Q: In VS Code, I used to have to re-pick where Claude Code saves a permission every time I started a new session. Do I still need to do that?**

Not since Claude Code 2.1.45, released on February 17, 2026. The choice you're describing is the permission destination, which has three options: project, user or session. That release improved it so that the choice persisted across sessions. If you picked project in one session, for example, the selection carried over to the next one. The improvement was listed specifically for VS Code. If you are still being reset each time, check whether your version is older than 2.1.45.